Before tuning the link between Claude and a cycling-apparel brand's returns server, a developer opens the tunnel's page in claude.ai and looks for **Connect tokens**. It isn't there.

That absence identifies the tunnel as a research preview MCP tunnel. In claude.ai, the page of such a tunnel shows at least one of three signs: a **Beta** badge, a **Beta token**, or no **Connect tokens** section.

The finding changes the order of work. An existing research preview tunnel has its own path for upgrading from research preview. The developer should read Anthropic's guidance on that upgrade first, before editing proxy settings or Helm chart values for the Claude Enterprise MCP tunnel stack.